`POST /v1/organizations/invites` is the Admin API endpoint that invites a person to a Claude Enterprise (claude.ai) organization. Calling it sends an invitation email, and the response is the new invite. The server chooses the invite's expiry and reports it in `expires_at`. Only two values are accepted for `role` on a Claude Enterprise invite: `user` and `managed`.